A Business Associate Agreement (BAA) affects Enterprise Frontier Safeguards (EFS) differently depending on who it is signed with. EFS keeps retained prompts and responses in customer-controlled storage. A BAA with the cloud provider does not permit protected health information (PHI) in EFS traffic; PHI must stay out regardless. A BAA with Anthropic means EFS is not currently available to that company's organization as a platform on Amazon Bedrock, a platform being a company that serves Claude to its own customers through Bedrock.